An IT administrator keeps a hook that counts which files Claude reads in Claude Code. Files mentioned with `@` never appear in the count. She put a variable meant to fix this in the repository's project settings, and nothing changed.

By default, Claude Code inserts `@`-referenced files while building the prompt, with no tool call, so PreToolUse hooks (which run before a tool call is processed) never see them. This setting turns the insertion off:

```bash
CLAUDE_CODE_DISABLE_FILE_MENTIONS=1
```

Claude Code ignores the variable in project and local settings, which explains her result. It has to be set in the shell, user settings, or managed settings, and it needs Claude Code v2.1.299 or later. Claude then receives the mentioned paths with a note to read them using its file tools. If it does read them, her matching PreToolUse hooks run.